Mantic, which the Claude marketplace presents with the tagline "Explore judgemental forecasts", has 24 tools named in its listing. They fall into five areas: forecasts, drafts of forecasting questions, scenarios, dashboards and search. One example from each area, in that order, is `get_forecast`, `create_question_draft`, `propose_scenarios`, `list_dashboards` and `search`.